Sensitivity labels from Microsoft Purview, known as MIP labels, are shown in the Compliance API Activity Feed for files that members upload to a chat or a project. The feed is the reverse chronological record of activity across an organization, available at `GET /v1/compliance/activities`. Calling it requires the `read:compliance_activities` scope on a Compliance Access Key or an Admin API key.